# A conversation about leftover Secrets after an MCP tunnel CA swap

Two engineers were finishing a CA replacement on a Claude Enterprise MCP tunnel installed with Helm as `mcp-tunnel`. They had supplied the certificate authority (CA) and its key themselves, through the `certificates.caSecret` value.

**Ines:** The rollout restart ended. How do I know no old pod survived?

**Tomas:** List the gateway pods in each cluster and look for one:

```bash
kubectl -n mcp-tunnel get pods -l app.kubernetes.io/component=gateway
```

**Ines:** None left. Why be so strict about that?

**Tomas:** Revoking a CA cuts off whatever still uses it, immediately. Those requests keep failing until an Owner re-adds the CA or we replace it. So we store the new key in the secrets manager, pass a tool-call test, and only then ask an Owner to revoke the CA with the old fingerprint.

**Ines:** And after the revocation we're finished?

**Tomas:** On Helm, one step remains. In every cluster, we delete the old CA's Secret. We wrote down its name from `certificates.caSecret` before changing the value.

**Ines:** I see another one. The certificate check didn't print `OK` the first time, so I repeated the issuing step and created a second new Secret.

**Tomas:** Then one of your new Secrets is unused, and it gets deleted in the same cleanup, cluster by cluster.

**Ines:** Which of the two is safe to remove?

**Tomas:** Read `certificates.caSecret` in `values.yaml`. The Secret named there stays, and so does the `mcp-tunnel` Secret. The recorded old Secret and the unused new one go.